**Q: When someone installs my plugin from the Claude plugin directory, they get my whole repository, right? I keep helper scripts in a top-level `scripts` folder next to the plugin.**

They don't. People who install a plugin from the Claude plugin directory receive only the plugin folder, meaning the folder that contains the manifest `.claude-plugin/plugin.json`. If that folder is a subfolder of your repository, a sibling `scripts` folder never reaches them. Everything the plugin runs has to be inside the plugin folder, so move those helpers in.

The rest of the repository still matters at submission time. Most of the developer portal's checks read the plugin folder, but a few also read the rest of the repository, such as the checks on total repository size and on `.gitattributes` files.